**Q: My top students always get "more of the same" as enrichment. What does the k12-lesson-differentiation skill require of an above-level math extension?**

Anthropic's k12-lesson-differentiation skill tests each extension with a question from its math reference: "what new thinking does this require that the at-level student isn't already doing?" Four types qualify. A new cognitive operation has students analyze, evaluate or create where at-level students apply (a Bloom/DOK shift). Structural insight involves a generalization, equivalence or inverse relationship that at-level work treats as a single instance. A forward-standard preview brings in a real conceptual element from a higher-grade standard, not just notation or vocabulary. An open generative task has the student write a problem, design a counterexample or construct an argument from scratch. Notation swaps alone, more of the same and restatements are rejected.